Zoom User OAuth 2.0, the method for apps that act on behalf of individual users, runs in seven steps according to the Zoom plugin's Authentication Guide. First the user clicks "Connect to Zoom". Second, the app redirects to the Zoom authorization URL. Third, the user grants permission. Fourth, Zoom redirects to the app's callback with a code. Fifth, the app exchanges that code for an access token. Sixth, it uses the access token for API calls. Seventh, it refreshes the token once it has expired.